**We're deciding whether to run our assistant on Bedrock's InvokeModel endpoint. It relies on tools, reasoning, and cached prompts. Which core Claude features actually work there?**

Amazon Bedrock's `bedrock-runtime` endpoint, which serves the `InvokeModel` and `Converse` APIs, supports these Claude features:

- Messages API
- Prompt caching, using explicit cache breakpoints
- Thinking
- Citations
- Structured outputs
- Tool use, including the Bash tool, computer use tool, memory tool, and text editor tool

Check which tools your assistant depends on, because server-side tools (code execution, web search, web fetch, advisor) are unsupported on this endpoint. For any other feature, look at the Availability information in its Claude documentation, where this endpoint is labeled Amazon Bedrock (`bedrock-runtime`).